Working with account data in Claude without moving between dashboards and without exporting files is the stated aim of one Claude marketplace plugin. Its intended users are active brands that hold real account data across three areas: Research, Ads, and Commerce. That description comes from the listing for the Helium 10 plugin, which presents Helium 10 as a native part of Claude workflows for accounts on an active Diamond plan.